Claude Fable 5 (`claude-fable-5`) and Claude Mythos 5 (`claude-mythos-5`) are an earlier Fable and Mythos release, still served and selectable by ID. Their tier, limits and per-token pricing match Claude Fable 5.1, with one exception: cache reads cost $1/MTok (per million tokens) instead of $0.25. Claude Mythos 5 is for verified organizations only. New work should prefer `claude-fable-5-2`.